**Claude Managed Agents in the Anthropic Ruby SDK**

Claude Managed Agents gained support in the Anthropic Ruby SDK (anthropic-sdk-ruby) with version 1.31.0, released on 2026-04-08. That API addition was the only feature listed for the release. Later Ruby SDK versions built on it: 1.36.0 (2026-04-23) brought the Managed Agents Memory public beta, and 1.39.0 (2026-05-06) added multiagents and outcomes, webhooks and vault validation for Managed Agents.